Aisha keeps every fleet setting in version control and prefers writing it by hand to clicking through a settings window. She needs to know which entries the desktop Claude app always expects for her company's Google-billed subscription.

For Claude Desktop on 3P (19.9903.0 or later) with Claude Models on Google Cloud (Anthropic managed), the Anthropic-operated Claude API billed through Google Cloud, four configuration keys apply to every authentication method:

| Key | Value |
| - | - |
| `inferenceProvider` | `anthropicGoogleCloud` |
| `inferenceAnthropicGoogleCloudProjectId` | The project's ID or number |
| `inferenceAnthropicGoogleCloudWorkspaceId` | The ID that starts with `wrkspc_` |
| `inferenceCredentialKind` | `interactive`, `vendor-profile` or `helper-script` |

Aisha's project ID happens to contain a colon, and in that case the project number must be used instead. Her chosen method then determines which further keys she adds, such as `inferenceCredentialHelper` for a helper script.